Each thing Claude does in the browser depends on a Chrome permission granted at install. Reading a page's text relies on `scripting`, and the actual clicking, typing, and screenshots rely on `debugger`. Accurate clicks need the screen's size, supplied by `system.display`. Opening, closing, and switching tabs uses `tabs`, and keeping Claude's tabs in their own colored group, apart from your personal ones, uses `tabGroups`. Stepping in when you are on a high-risk website depends on `webNavigation`. All six are required by the Claude in Chrome extension.